**Q: If I call Sentry's bulk issue endpoint and forget the filter, I assume it just does nothing?**

That assumption is mistaken, and the mistake is destructive. The `sentry-api` skill reference in Anthropic's claude-tag-plugins repository warns about `PUT/DELETE /api/0/organizations/{org}/issues/`, the bulk endpoint. Issues are selected by ID or by query:

```
PUT /api/0/organizations/{org}/issues/?id=1&id=2
DELETE /api/0/organizations/{org}/issues/?query=is:ignored
```

With neither `id` nor `query`, the call changes or deletes up to 1,000 unresolved issues. A blank filter gives no protection either, because an empty `query=` matches resolved issues too. The bulk PUT takes the same body as the PUT on a single issue, with fields such as `status` and `assignedTo`.